**A compaction in three stages: before, on, and after the trigger**

Compaction on the Claude Messages API summarizes a conversation once its prompt passes a token trigger. An agent that must break its prompt cache can do so at any of three stages. Anthropic priced each one in August 2026 with a triage agent on Claude Sonnet 5, the 5-minute cache, and an 80,000-token trigger. The changes were a switch from low to default effort and one added tool.

**Before the trigger.** Made mid-session, at requests 12 and 17, the changes gave the most expensive sessions, at $0.95 each.

**On the trigger.** Six sessions on August 25, 2026 made both changes on the triggering request and cost $0.92 per session. Because the prefix had just changed, the summarization pass wrote its 81,000-token context into the cache instead of reading it, and that pass alone cost $0.21.

**After the trigger.** Holding both changes until the first request after the first compaction left the same pass at $0.04 and the session at $0.75.

These prices describe Claude Sonnet 5. Whether the request after a compaction is accepted was tested separately, on November 9, 2026, on Claude Opus 5.5 and Claude Fable 5.2 with adaptive thinking, no caching, and `prefix_mismatch_behavior` set to `"error"`. A request of roughly 55,700 tokens crossed a 50,000-token trigger, and the reply held a compaction block and then a thinking block. Returning that reply untouched with one new user turn succeeded. Adding a tool at that point got a 400 error, so the cheapest stage on Claude Sonnet 5 was a stage where those two models rejected a tool change under that setting.